**Q: I pasted the Claude Agent SDK "checkpoint before risky operations" example and `your_revert_condition` isn't defined anywhere. Which import am I missing?**

None. `your_revert_condition` (Python) and `yourRevertCondition` (TypeScript) are placeholders, not SDK exports, and the example deliberately leaves them undefined. In this file checkpointing pattern you keep the latest checkpoint UUID in `safe_checkpoint` and decide for yourself when to restore files to it. Replace the placeholder before running with your own check, such as error detection, a validation failure or user input. In Python, inside the response loop, the line to change is the `if`:

```python
if your_revert_condition and safe_checkpoint:  # replace with your own check
    await client.rewind_files(safe_checkpoint)
    break
```